**The prompt-cache invalidation hierarchy**

The invalidation hierarchy describes how far a change to a Claude API request damages the prompt cache. There are three tiers: the tools cache, the system cache and the messages cache, matching the render order `tools`, `system`, `messages`. A change invalidates only its own tier and the tiers below it. Editing the system prompt, for instance, loses the system and messages caches and keeps the tools cache. Not every parameter change therefore forces everything to be rebuilt.